**Q: Just confirming: with the termination-review skill in Anthropic's employment-legal plugin, even one high-risk flag means escalation has to happen before we let the person go?**

Correct. The skill, part of the anthropics/claude-for-legal repository, tells Claude that if any high-risk flag fires, the case should be escalated before the termination proceeds. Its wording on timing is "Not after. Before." A single flag is enough, whether it is a recent complaint, protected leave, thin documentation or another item on the list.

Escalation follows the table in the plugin's configuration file, `~/.claude/plugins/config/claude-for-legal/employment-legal/CLAUDE.md`. The skill also instructs Claude not to proceed without sign-off once a flag has fired.